Without a payroll connector, a small business owner keys the payroll figures into their provider by hand. That job is meant to be copying, not reworking, so Anthropic's payroll-prep skill arranges the same payroll data in the sequence the owner's provider requests it. The Small Business plugin's run sheet format names this output the manual-entry sheet and ties it to the case where no connector is present.